**Limiting one organization's draw on a funding pool**

Several organizations in Claude for Government may share one billing account, the tenant's pool of credit. A tenant administrator who wants to restrict how many dollars a single organization takes from that pool over 5 hours or over 7 days can place a limit on either window. That per-organization limit is called a spend cap.